A help desk technician at a college, Marcus, gets two tickets about failed Claude Code installs. One comes from a lecturer on Linux, the other from a lab assistant on Windows, and he is about to loosen folder rights on both machines by guesswork.

Guessing isn't needed. When a Claude Code install fails on permissions, its error names the exact path it couldn't create or write, so Marcus should ask for the full message and start from that path.

The platform also changes the odds. On Windows, the Claude Code install writes under `%USERPROFILE%`, which the user can write to by default. Directory permission problems therefore rarely apply to the Windows ticket, and unless the error names an unwritable path, Marcus should look for another cause there. The Linux ticket is where checking folder permissions is worthwhile.